The team behind a birdwatching log wants fine control over which links Claude may open: none from what members type, and only those from one sightings lookup tool. They wonder whether typed links can be filtered just as selectively.

In the Claude API's web fetch tool, the `url_sources` parameter lets any of its three sources be turned off with `{"type": "none"}`. The tool-naming filters `"only"` and `"except"` are accepted by two keys, `client_tool_results` and `server_tool_results`. The `user_input` key, which covers URLs in user messages, takes just `"all"` or `"none"`.

```json
{
  "type": "web_fetch_20260309",
  "name": "web_fetch",
  "url_sources": {
    "user_input": { "type": "none" },
    "client_tool_results": {
      "type": "only",
      "tools": [{ "type": "tool_reference", "name": "find_sightings" }]
    },
    "server_tool_results": { "type": "none" }
  }
}
```

`find_sightings` must be a client tool in the same request's `tools` array.